**Pattern catalog: three shapes of code inside the container**

Under programmatic tool calling on the Claude API, a supported model such as `claude-opus-5-6` writes Python that runs in a code execution container and calls the developer's tools. A tool that allows a code execution caller appears there as an async function. It accepts one dict of arguments and returns a string, namely the text of the developer's `tool_result`. The illustrative snippets below assume a tool named `query_database` that returns JSON rows, with `json` and `asyncio` imported.

*Fan out.* Independent calls can run in parallel. Since the functions are async, `asyncio.gather` combines them, and top-level `await` collects the results.

```python
a, b = await asyncio.gather(
    query_database({"sql": "<sql>"}),
    query_database({"sql": "<sql>"}),
)
```

*Chain and branch.* Calls made one after another, or in a loop, proceed without Claude being sampled in between, which saves both tokens and latency. The code can also inspect an intermediate result and decide what to do next.

```python
rows = json.loads(await query_database({"sql": "<sql>"}))
if not rows:
    rows = json.loads(await query_database({"sql": "<fallback sql>"}))
```

*Reduce.* Intermediate results live in the program and never enter Claude's context window, so a large result can be filtered or aggregated first.

```python
rows = json.loads(await query_database({"sql": "<sql>"}))
print(len(rows))
```

The `json.loads` call recurs because the return value is always a string; the code parses it whenever it needs lists or dicts. All three shapes require the code execution tool at version `code_execution_20260120` or later.